**What's the URL for a Managed Agents thread on Google Cloud?**

*We use Claude through Google Cloud (Anthropic managed). Where do the project and workspace go when I want to retrieve a session thread, and how do I authenticate?*

Both go in the URL, ahead of `/invoke/` and the usual thread path. The beta Get Session Thread call looks like this:

```bash
curl https://claude.googleapis.com/v1/projects/$ANTHROPIC_GOOGLE_CLOUD_PROJECT/locations/global/workspaces/$ANTHROPIC_GOOGLE_CLOUD_WORKSPACE_ID/invoke/v1/sessions/$SESSION_ID/threads/$THREAD_ID \
    -H 'anthropic-version: 2026-10-21' \
    -H 'anthropic-beta: managed-agents-2026-04-01' \
    -H "Authorization: Bearer $(gcloud auth application-default print-access-token)"
```

The host is `claude.googleapis.com` and the location segment is `global`. For authentication, the bearer token comes from running `gcloud auth application-default print-access-token` inline. The request also sends `anthropic-version: 2026-10-21` and the Managed Agents beta header `anthropic-beta: managed-agents-2026-04-01`.